**I'd heard that dropping another account's thinking blocks for bad standing was an Opus thing. If we move to Sonnet or Fable, are we clear of it?**

That depends on the version, and the rule reaches well beyond Opus. It does cover Claude Opus 5.6, Claude Opus 5.5, and Claude Opus 5. It also covers requests to Claude Fable and Claude Mythos models, Claude Sonnet 5.6, Claude Sonnet 5.5, and Claude Haiku 5.5.

On any of these models, the API can drop a thinking block that came from another account once that account is no longer in good standing. The drop doesn't fail the request, and the model responds without the reasoning in that block.